# How to verify Claude Tag identity tokens at your own gateway

With Federated agent access, Claude Tag authenticates to a gateway you run by sending a signed JSON Web Token (JWT). These steps cover key handling, the expiry check, and the console's connection check.

1. **Locate the keys.** Fetch the OpenID Connect discovery document and follow its `jwks_uri` to the JSON Web Key Set (JWKS). Neither URL requires authentication, because both documents are public.

   ```text
   https://identity.anthropic.com/agents/.well-known/openid-configuration
   https://identity.anthropic.com/agents/jwks.json
   ```

2. **Allow one algorithm.** Accept ES256 and nothing else. A token with any other `alg` value, `none` included, should be rejected.

3. **Plan for rotation.** The signing keys change, so never pin one. Pick the key whose ID matches the token's `kid` header. When the `kid` is unknown, download the JWKS again before you reject the token. Most JWKS libraries already behave this way by default. This step is yours only when you run the verifier, since AWS and Google Cloud maintain their own key caches.

4. **Tolerate clock drift.** Allow up to 60 seconds of skew when checking `exp`. Think of `exp` as the earliest time a token may stop working, not a precise cutoff, because cloud providers add grace of their own.

5. **Check the organization.** Match `iss` exactly against `https://identity.anthropic.com/agents`, then check `sub` or the `tenant` claim, since all Claude Tag organizations share that issuer.

6. **Handle the test agent.** The console tests a gateway by presenting a token for a reserved test agent in your organization. The **Connect a gateway** dialog lists it as the **Control subject**. Respond to that token with a 2xx status so the check can pass, and give that subject no access.